Is one added turn of latency worth a much smaller starting context? For a Claude Platform agent with 10 or more tools, most of them idle on a given turn, that trade fits. Loading every tool definition upfront spends context on schemas that go unused. Letting Claude look a tool up when it needs one brings a large reduction in baseline context usage, and the lookup turn is the small delay accepted in exchange. The approach that makes this trade is tool search.